**Two custom tool calls were waiting on my code. After I returned the first result an error appeared, so should I assume the script is gone?**

Not in this case. Claude Managed Agents (beta) sessions with async tools run tool calls from the agent's scripts, and a thread idles at `requires_action` when a call needs your answer. Suppose an `exhausted` error (a `session.error` whose `retry_status` type is `exhausted`) comes from outside a model request as the thread starts to run again. If a call still waits on you, as your second one does, the idle event has `requires_action` again and the scripts stay open. The answer that you sent stays unread until the thread gets its next input.